**One list of sessions for a group of companies**

Priya administers Claude for a parent company with several subsidiaries. Each month she asks every subsidiary's IT lead how much their staff use Cowork and Claude Code, then merges the replies by hand.

The Claude Compliance API answers this with its "List local sessions" endpoint, `GET /v1/compliance/apps/sessions/local`. It lists local sessions, meaning sessions run in products such as Cowork or Claude Code, across the organizations that the API key may read. Organizations outside the key's reach are not covered. The `anthropic-version` header is required, and the `x-api-key` header is optional. This call authenticates with a bearer token:

```bash
curl https://api.anthropic.com/v1/compliance/apps/sessions/local \
    -H 'anthropic-version: 2026-10-21' \
    -H "Authorization: Bearer $ANTHROPIC_COMPLIANCE_API_KEY"
```

The response holds one page of sessions in its `data` array.